Claude can return several tool calls in one response, and some of them may appear to depend on others in that same group. A call run in parallel can then fail because its prerequisite has not completed. Developers on the Claude API can make such groupings less frequent by placing one line in the system prompt:

```text
Only batch tool calls that are independent of each other.
```